So that a user can review on-chain wallets before they go to Tres Finance, Claude presents a markdown table in plain text, with columns #, Name, Address, Network, Tags and Status; an HTML widget is ruled out. A line in the form `X new | Y already exist | Z errors` sums it up, and each error follows underneath with its row number:

```
Errors:
- Row 3 (Bad Wallet): Invalid SOLANA address format
```

None of this may appear before OC-4 validation and the Tres API lookup for existing wallets have both finished. That hard gate is Step OC-5 of `tres-wallets-upload` in the TRES Finance plugin for Claude Code.